The use-case-triage skill in Anthropic's ai-governance-legal plugin (claude-for-legal repository) includes a jurisdictional scope check. Claude is told to ask who is affected by the proposed AI use case (employees, customers, the general public or specific groups) and where those people are, not just where the company is. It then checks the use case against every regime listed under `## Regulatory footprint` in the practice profile, the team's CLAUDE.md configuration file, not just the primary one, and flags any conflicts.